# The 4.6 dividing line in Claude model naming

Claude model IDs fall into two eras, and the Claude 4.6 generation is the boundary between them. Knowing which side a model sits on tells you most of what its ID looks like on each platform.

**Earlier models carry a date.** Before the 4.6 generation, the ID ends in an eight-digit snapshot date placed after the minor version. No model from 4.6 onward uses this pattern.

```text
claude-{name}-{major}-{minor}-{YYYYMMDD}
claude-haiku-4-5-20251001
```

**Later models carry none.** From the 4.6 generation on, the date is gone and the minor version is optional:

```text
claude-{name}-{major}[-{minor}]
```

The brackets mark the segment that appears in `claude-opus-4-7` and disappears for major-version releases such as `claude-opus-5` and `claude-sonnet-5`.

The boundary also decides whether the two Google Cloud offerings agree. For pre-4.6 models, Claude Models on Google Cloud (Google managed) joins the date with an at sign, as `claude-{name}-{major}-{minor}@{YYYYMMDD}`, whereas Claude Models on Google Cloud (Anthropic managed) keeps the Claude API spelling. For 4.6 and later, both offerings match the Claude API.

Amazon Bedrock's suffix does not change cleanly at the boundary, because one 4.6 model kept a shortened suffix:

| Models | Suffix | Example |
|---|---|---|
| Dated pre-4.6 models on `bedrock-runtime` | `-v1:0` | `anthropic.claude-haiku-4-5-20251001-v1:0` |
| Claude Opus 4.6 | `-v1` | `anthropic.claude-opus-4-6-v1` |
| Claude Sonnet 4.6 onward | none | `anthropic.claude-sonnet-4-6` |

Claude Opus 4.6 is the last Bedrock ID to include `-v1`; Anthropic dropped the suffix starting with Claude Sonnet 4.6.